**Worked example: trying `blast-radius` for one Claude Code session**

Priya wants a chance to stop and look before Claude Code runs a destructive shell command. This is a job for a mod, a plugin whose JavaScript or TypeScript handlers run inside Claude Code. Mods can step into a tool call or a request: they can hold a call while asking the user a question, answer a call without running the tool, or send a single request to a different model. The first of these abilities is the one she needs.

Anthropic publishes sample mods in the `claude-code/mods` directory of the `anthropics/claude-code-playground` repository on GitHub. One of them, `blast-radius`, holds a risky shell command such as `rm -rf` or a force push, shows what the command would change, and offers buttons to proceed or cancel.

Priya clones the repository and opens `claude-code/mods/blast-radius`. Every sample is a complete plugin, and its README explains how it was built. She notes two conditions: the samples are shared as they are, without support, and a sample runs with her own permissions. Before loading anything, she runs `claude plugin validate` in her shell on the mod's directory, which lists the mod's hooks and calls without running it.

Satisfied with the list, she starts Claude Code with `--plugin-dir` pointing at the `blast-radius` directory, which loads the mod for that session alone. When Claude later attempts a force push, the mod holds the command, and Priya reads what it would change before choosing a button.